# Code Review: A Create Agent Request for Claude Managed Agents

A pull request adds this raw HTTP call to the Claude API in order to create an agent:

```http
POST /v1/agents

{
  "description": "Triages incoming bug reports.",
  "model": {
    "id": "claude-opus-4-5",
    "effort": {"type": "high"},
    "speed": "fast"
  }
}
```

**1. The beta header is missing.** Create Agent is a beta endpoint, so `anthropic-beta` has to include `managed-agents-2026-04-01` on this request.

**2. There is no `name`.** The body needs both `model` and `name`. The name is for humans to read and must be between 1 and 256 characters. The `description` is fine as written, since it is optional and well under its 2048-character cap.

**3. The model is deprecated.** `claude-opus-4-5`, along with its dated form `claude-opus-4-5-20251101`, reaches end-of-life on January 22, 2027. Please switch to `claude-opus-5-5`, the recommended migration target.

**4. The `effort` value is valid.** This field controls how hard Claude works on each inference call. The object `{"type": "high"}` is accepted, and so is the bare string `"high"`, which is shorter.

**5. Please confirm `speed`.** The `fast` mode produces output tokens significantly faster but at premium pricing, and not every model supports it. An unsupported pairing of model and speed is rejected when the agent is created. Leaving the field out gives the default, `standard`.

Suggested revision:

```http
POST /v1/agents
anthropic-beta: managed-agents-2026-04-01

{
  "name": "Bug triage",
  "description": "Triages incoming bug reports.",
  "model": {"id": "claude-opus-5-5", "effort": "high"}
}
```